**Making a workflow answer @claude mentions**

To have Claude reply when someone writes @claude on GitHub, a workflow step needs the action reference and an API key, and it leaves out `prompt`:

```yaml
- uses: anthropics/claude-code-action@v1
  with:
    anthropic_api_key: ${{ secrets.ANTHROPIC_API_KEY }}
```

The mention itself starts the work, which is why `anthropic_api_key` is the only entry under `with:`. A step written this way runs Claude Code Action in its Interactive Mode, also named tag mode, as shown on the action's Experimental Features page, whose features are not supported for production use.